Of the three values that define a spending cap on a Claude Managed Agents session (beta), only one is really up to the developer. The kind of cap is fixed as `limit`, and the currency currently has to be `USD`. What varies is the amount, written as a string in US cents, so $1.25 becomes `"125"`:

```json
{
  "type": "limit",
  "max_list_cost": {"amount": "125", "currency": "USD"}
}
```

This object is passed as `budget` when the session is created.